Running a self-hosted sandbox worker on Claude Platform on AWS takes a small group of permissions: reading the environment (`GetEnvironment`), processing its work (`ProcessEnvironmentWork`), reading and updating sessions (`GetSession`, `UpdateSession`), reading skills (`GetSkill`) and authenticating with an API key (`CallWithBearerToken`). AWS packages exactly these in its narrowest managed IAM policy for the job. Give the worker's authenticating principal `AnthropicSelfHostedEnvironmentAccess`.